**How Claude Code reports on hooks through OpenTelemetry**

Three OpenTelemetry events describe hooks in Claude Code: one says that a hook is configured, one that hooks began running, and one how they ended.

At session start, Claude Code logs `claude_code.hook_registered` once for each configured hook. Because it follows configuration rather than activity, this is the event to use for an inventory of active hooks across a fleet. The other two events complement it with per-execution data.

`claude_code.hook_execution_start` is logged when one or more hooks begin executing for one of these hook events:

- Tool calls: `PreToolUse`, `PostToolUse`, `PostToolUseFailure`, `PostToolBatch`, `PermissionRequest`, `PermissionDenied`
- Prompts and turns: `UserPromptSubmit`, `UserPromptExpansion`, `PreSkillShellCommand`, `Stop`
- Subagents and tasks: `SubagentStart`, `SubagentStop`, `TaskCreated`, `TaskCompleted`, `TeammateIdle`
- Sessions and models: `SessionStart`, `Setup`, `PreModelSwitch`, `PostModelSwitch`

The results of the hooks counted in a start event arrive in `claude_code.hook_execution_complete`. Four counters divide the outcomes. `num_success` counts hooks that completed successfully, `num_blocking` those that returned a blocking decision, `num_non_blocking_error` those that failed without blocking, and `num_cancelled` those cancelled before completion. `total_duration_ms` gives the wall-clock duration of all matching hooks.

All three events share a `safe_mode` attribute on Claude Code v2.1.169 or later. Its value is the string `"true"` when the session was started with `--safe-mode`, and `"false"` otherwise.